**Q: Before using Claude for M365, I want to know how many used cells my Excel workbook has. How do I work that out?**

Go to each sheet and press Ctrl+End to move to its last cell. Multiply the number of the last row by the number of the last column, then add the results for all sheets. A last cell of Z100000 is column 26 and row 100,000, which comes to about 2.6 million cells. Formatting on empty cells moves the last cell, so a sheet can count as larger than its data. As a directional guide for Claude for M365, a total under 1 million works well, 1 to 5 million is higher risk, and over 5 million is use at your own risk.